At a game studio, Rafael maintains two machines with the same mistake: a read-only working directory. The newer machine refuses to start. The older one starts normally, accepts developers' sessions and then fails them.

Both are runners in a Claude Code self-hosted environment, which runs cloud sessions inside the studio's network and is in public beta on Team and Enterprise plans. A version difference explains the contrast. Before v2.1.225, the runner didn't check its base directory at startup, so an unwritable directory failed sessions after pickup. From v2.1.225, the runner exits at startup with `cannot create or write to base directory`.

On both machines, Rafael corrects the ownership of the directory set by `--base-dir` (default `/workspace`) or points `--base-dir` at a writable path.